**Productivity and team metrics in the Claude Code ROI Measurement Guide**

The Claude Code ROI Measurement Guide, which covers return on investment (ROI) and is hosted at anthropics/claude-code-monitoring-guide, counts productivity and team analytics among its key tracked metrics. Productivity is measured by PR (pull request) count, commit frequency and session duration. Team analytics consist of usage by developer and adoption rates.